**We enforce Conditional Access device and token-protection policies across Windows, macOS and some Linux machines. Which Foundry sign-in option in Claude Desktop on 3P handles that?**

Set `inferenceFoundryAuthFlow` to `broker`. Claude Desktop on 3P then signs users in to Microsoft Foundry through the operating system's identity broker: Web Account Manager on Windows or Company Portal on macOS. The broker issues the token, so this flow can satisfy Conditional Access device and token-protection policies.

Two conditions apply. The broker flow does not work on Linux, so it won't cover those machines. You also need to add the broker's redirect URIs to the Entra ID app registration.